The toggle for sharing with groups is a Claude organization setting that covers sharing a skill with a group. A skill gives Claude access to specialized knowledge and workflows. This toggle exists on Enterprise plans only, so Team plan organizations don't have it. It is off by default, and an organization owner turns it on in Organization settings > Skills. It is a separate control from the Skill sharing toggle.